**Who can use the Claude Compliance API?**

*Question:* I was told the Compliance API is strictly an Enterprise plan thing, and that Claude for Government customers just use that same one. Correct?

*Answer:* Neither part is quite right. Enterprise plan organizations do have access to the Claude Compliance API, which pulls activity feed events, chat data, and file content programmatically, but they aren't the only ones: it is also available to Claude Platform customers in Claude chats. The government case works differently from what you heard. An organization on one of Anthropic's dedicated government deployments, such as Claude for Government, uses a separate Compliance API rather than the one offered to Enterprise and Claude Platform customers.